The .NET 10 SDK is the system requirement for the C# weather server in the Model Context Protocol (MCP) "Build an MCP server" quickstart, and higher versions also qualify. Developers who don't have `dotnet` yet can download it from the official Microsoft .NET website. Once it is installed, one terminal command verifies the installation before any project work begins:

```bash
dotnet --version
```